Verification, code review and security became the new bottlenecks once agentic coding removed the need to type code, while writing code, tests and refactors rarely held up work any longer. That was the experience of the Claude Code team as described at Code w/ Claude SF 2026 by its Director of Engineering, Fiona Fung. She contrasted it with earlier years, when the costly resource in building applications was engineering bandwidth and both waterfall and, later, agile were designed around that expense.